A logistics company resells a shipment-tracking assistant through several clouds. Its developer is writing a test plan for cases where Claude declines a request and needs to know where to test Managed Agents as well as direct calls.

The relevant feature is classifier refusals, produced when a safety check on a request or response declines it. Setting aside the Claude API itself, Claude Platform on AWS is the only cloud platform that lists Managed Agents support for classifier refusals, and that support is in beta. The others list only the Messages API: Amazon Bedrock, Amazon Bedrock (bedrock-runtime), Claude Models on Google Cloud (Anthropic managed and Google managed), and Microsoft Foundry (hosted on Anthropic and hosted on Azure).

So the cloud test plan needs a Managed Agents case for Claude Platform on AWS alone. Every platform gets a Messages API case that checks for `stop_reason` set to `refusal`.